**The `--version` flag on MCP tunnel upgrades**

`--version` pins the chart release that `helm upgrade` pulls, and it belongs on every upgrade of the Anthropic MCP tunnel chart so that a newer chart doesn't arrive unexpectedly. Routine edits to routes, replica count or NetworkPolicy are applied with the command below. The chart deploys MCP tunnels for Claude Platform, a research preview, on Kubernetes.

```bash
helm upgrade mcp-tunnel \
  oci://us-docker.pkg.dev/anthropic-public-registry/charts/mcp-tunnel \
  --version 2.1.0 \
  -n mcp-tunnel \
  -f values.yaml
```